A wealth adviser wants the latest picture of American growth, prices, jobs and central bank policy for a client meeting, but he has no idea what codes the data provider uses for those series.

The `/macro-rates` command in the LSEG Financial Analytics Plugin (Anthropic's anthropics/financial-services repository) handles this in its second step. It tells Claude to call the `qa_macroeconomic` tool for four indicators: GDP growth as a quarterly series, CPI/inflation as a monthly series, the unemployment rate as a monthly series, and the policy or central bank rate.

The series are identified by codes called mnemonics. To discover which ones are available, the command has Claude use wildcard mnemonic patterns such as these:

```
US*GDP*
US*CPI*
```

The adviser supplies the country, US, and the patterns do the work of finding the matching series.